**When is it safe to fetch product descriptions from a batch?**

A retailer sends 5,000 product-description prompts to Claude through the Message Batches API and wants to know the earliest moment to collect the text. That moment comes when all 5,000 requests have finished processing, not when the first few have. The batch object announces it in one field: `processing_status`, which reads `in_progress` from creation onward and switches to `ended` when the results are ready.